**The `permission_mode.dangerously_always_allow` slug**

`permission_mode.dangerously_always_allow` is a slug in `disabled_features`, the configuration key that turns off features of the Claude for M365 add-ins. It removes the "Dangerously always allow" button from approval cards. That button is the one that switches a user to the mode shown as "Skip all permissions". Users who are already in that mode when the slug applies are moved to "Accept all edits".